**Q: I sanity-checked my metrics before starting `/claude-api hillclimb`, and they were all wired up. That's a one-time thing, right?**

It isn't. The spot-checks done before the loop starts get re-applied to every new round's row before that row is trusted or shown to anyone. Check the row in the status table, and if you use the full viewer (`build-report.mjs`), check it in the report's Summary tab too.

Each metric column and each performance column has to pass three tests: it is present, its value is plausible, and it is consistent with the change made that round. For example, compare what the change predicts for latency or output tokens with what those columns actually show. A failed check points to a bug in the eval runner.